QuickDesign's model registry, the list of image and video models that the `quickdesign` CLI can call, is database-driven and does not stay fixed. New providers are added, versions are retired and tiers are repriced over time. For that reason the QuickDesign CLI skill instructs Claude, in bold, "Don't hardcode model assumptions", and tells it to query the registry first whenever it is choosing between alternative models.